"Set up and manage the new unified Claude experience for your Enterprise organization" is a Help Center article aimed at Enterprise organizations, covering setup and management of the unified Claude experience. A related guide, "Claude Cowork and unified Claude security best practices," addresses security. Claude Academy lists both as references for teams rolling out Claude Cowork.